A shift that begins one day and ends after midnight has all its hours assigned to the start day, except where the owner's policy says something else. The owner also has the final word in states with daily overtime. With no daily rule stated, the fallback is weekly overtime, and the owner is told plainly that it was used. Both defaults come from the table of overtime calculation edges in payroll-prep, a skill of Anthropic's Small Business plugin.